When sorting which Claude API calls must leave a sandbox, cleanup and lookup calls are often the ones that can stay. Deleting a session, environment or session resource, archiving an agent, session, environment or deployment, and reading any of those are untouched by the restriction errors. So are reads, archives and deletes of vaults and vault credentials, though a vault or credential being replaced should be removed from outside the sandbox. The exemption requires a key from the session's organization, and it concerns `limited` cloud sandboxes in Claude Managed Agents (beta).